Debt maturities, interest rates and covenants for a model's schedules are found in a filing's Debt note. For gross property, plant and equipment, accumulated depreciation and useful lives, the place to look is the Property, Plant & Equipment note. The Revenue note holds segment and geographic splits, while the Leases note separates operating from finance lease obligations. All four sit in the Notes to Financial Statements, and Step 5 of the 3-statement-model skill's SEC filings reference in Anthropic's anthropics/financial-services repository points to them.